A QuickBooks tool can return a figure with full confidence and still be wrong, and Anthropic's Small Business plugin catalogues seven ways this happens. Skills that pull QuickBooks reports, aging data or payroll are required to follow all of the resulting rules, with none left out. The catalogue lives in the anthropics/knowledge-work-plugins GitHub repository, at the path `small-business/shared/quickbooks-report-traps.md`.